Once a week, someone at a podcast-transcript editing startup copies each customer's request and token counts out of the Claude Console into a spreadsheet. The founders want those numbers inside their own internal dashboard, without the manual step.

The startup uses Linked billing in Claude Platform OAuth (beta), where each customer has a user profile in the app's organization. The Usage and Cost Analytics API reports usage for each user profile, so the back end can read it directly. The call needs an Admin API credential, and grouping by `user_profile_id` on the usage endpoint or the cost endpoint separates the customers.

The API counts the way the Console does. It includes requests paid for by the startup's organization as well as requests paid for by the customer. A dashboard total for one profile therefore covers both kinds, and shouldn't be labeled as usage that the startup alone paid for.